**History cleared in the middle of a ticket**

An agent's conversation history can be summarized and cleared while a piece of work is only partly done. Both compactions in a Claude Cookbook support-ticket run from November 24, 2025 landed mid-ticket. TICKET-3 had finished fetch and classify, 2 of its 7 steps, and TICKET-5 had finished fetch, classify and research, 3 of its 7. The timing followed token usage against `context_token_threshold`, not task boundaries, because that is how SDK-based compaction through `compaction_control` is triggered on the Anthropic Python SDK's beta tool runner (`client.beta.messages.tool_runner`, SDK 0.74.1 or later). On Opus 4.6, the recommended option is server-side compaction.